A freight-booking startup is consolidating its Google Cloud projects, and an engineer wants to retire the bucket where Anthropic writes safety records for its Claude workspaces. Her first plan is to revoke access in one afternoon and clean up later.

That bucket is customer-owned storage for Enterprise Frontier Safeguards (EFS), a Claude Platform beta that keeps a workspace's Sealed Safety Data in a bucket in the customer's own cloud account. Leaving a Google Cloud bucket has a fixed order, and breaking it can lose data:

1. Take every workspace off the bucket.
2. Send test requests with no sensitive data from each workspace, and list the bucket until no new objects arrive.
3. Stop any pipeline from applying the Terraform setup file, wait for the Anthropic account team to confirm that Anthropic has stopped using the bucket, and then remove only Anthropic's grants.

Revoking access comes last.